**The Google Tag Manager by Markifact plugin shows "Verified" in the Claude marketplace. That means Anthropic confirmed who the developer is, right?**

That's right. Each label of this kind is a developer tier, and Google Tag Manager by Markifact, a Claude plugin for auditing, building and publishing Google Tag Manager, has the tier called Verified. The claude.com marketplace explains the tier in one sentence: "Verified plugins come from developers whose identity Anthropic has verified." For this plugin the developer is Markifact, so the label says that Anthropic has verified Markifact's identity. The definition as written refers to the identity of the developer who made the plugin.